Paytm Payment Gateway on the Claude marketplace includes two tools for refunds and two for settlements. Its refund tools are:

```
fetch_refund_status
fetch_refunds
```

Its settlement tools are:

```
fetch_settlement_orders
fetch_settlements_by_date
```

The listing, which connects a Paytm merchant account to Claude, names tracking refunds and reviewing settlement status among the tasks a user can do through conversation.